**Glossary: security terms for async tools on the Claude API**

**Async tool.** A tool whose result can appear much later in the conversation than its call. The distance between call and result raises the chance that someone can pass fake text off as the result.

**Late result.** A result that the application delivers later in the conversation, after the call that asked for it. Once Claude has ended its turn, an application can send a `user` message that holds only late results. The role on that message is `user`, but the user wrote none of it, so it doesn't count as approval of a risky call in Claude's next response.

**Indirect prompt injection.** An attack in which someone who can influence text carried in tool output embeds instructions that try to redirect Claude. Typical carriers are a ticket, an email, a build log and a fetched page, all of which come from sources outside the developer's control. Any tool can carry such an attack, async or not.

**Fake result.** Text that resembles the result of a call that is still running. It can arrive inside the output of a different tool, and Claude sometimes treats it as the real thing. The Claude API can't prevent this, so an application has to plan for it.

**Untrusted output.** All tool output. For an agent with async tools, the term covers first results, late results and the output of every other tool while a call is running.

**`tool_result` block.** The place where tool output belongs. Applications keep tool output in these blocks instead of moving it into a `system` prompt or a plain user `text` block.